**Deciding on the optional inputs to a Binder Gauntlet PD-L1 run**

The PD-L1 sample of Binder Gauntlet, Anthropic's guide to de novo miniprotein binder design in its life-sciences repository, leaves a few choices to the user. Each depends on the tools at hand or on what the run should show.

**Does one of your predictors use an alignment for the target side?** If so, you need `target/Q9NZQ7.a3m`, a multiple-sequence alignment for the construct. The fetch script leaves it out. Build it ahead of the session using the alignment tooling that belongs to that predictor, and allow for network access, since the sample's README names this as the one step that may need it. If no predictor uses an alignment, the file has no job.

**Do you want to see where a therapeutic antibody sits?** PDB 5X8L shows PD-L1 in complex with the Fab of an approved anti-PD-L1 antibody and reveals which part of the PD-1-binding face the antibody covers. It is marked optional. PDB 5C3T answers a different question: it is the IgV domain on its own and gives an unbound view of the construct.

**Do you want a selectivity screen?** Use the IgV domain of human PD-L2 as the counter-target. PD-L2 (UniProt Q9BQ51) is the closest paralogue of PD-L1, and this optional screen corresponds to the gauntlet's specificity check A6.

**Should Claude see more structures?** For a first run, the README considers four or five entries plenty. To add more, search the Protein Data Bank by UniProt accession Q9NZQ7, where other public entries include more antibody complexes, small-molecule-induced dimers and the two-domain ectodomain.